**Keeping allow rules from approving a custom tool**

A TypeScript developer using the Claude Agent SDK may want a custom tool whose calls no allow rule can approve, even if the tool is listed in `allowedTools`. The setting for this is `permission_policy` with the value `always_ask`. It doesn't guarantee that `canUseTool` sees every call: `auto`, `plan`, and `bypassPermissions` modes can let Claude Code approve calls before the callback runs, and `dontAsk` mode results in denial.